**Q: Roughly 90% of our Claude traffic is staff tooling and 10% is a feature that outside users see, all in one organization. Majority wins, so Internal use?**

No, pick **Customer use**. For Enterprise Frontier Safeguards (EFS, in beta on Claude Platform), an organization with both uses should be marked Customer use in the Verification Portal, since **Internal use** means that only your team uses Claude.

Your staff tooling then gets its own home. The portal can create a separate Internal use organization for you or link one, and you move the internal traffic there afterward. Whichever route you take, the portal links the two organizations, and that link can't be undone, so choose the organization to link carefully.